**Which Anthropic SDK versions stopped sending the Skills beta header from the beta namespace?**

`client.beta.skills`, the beta namespace for the Skills API, stops sending `skills-2025-10-02` from these releases onward:

| SDK | First release without the header |
| --- | --- |
| Python | 1.2.0 |
| TypeScript | 0.122.0 |
| Go | 1.68.0 |
| Java | 2.59.0 |
| PHP | 0.45.0 |
| Ruby | 1.67.0 |
| C# | 12.44.0 |

On these versions it returns the same response shapes as the non-beta `client.skills`, for example `display_name` in place of `display_title`. The namespace is spelled `client.Beta.Skills` in C# and Go, `client.beta().skills()` in Java, and `$client->beta->skills` in PHP. Upgrading across one of these versions therefore changes what existing beta-namespace calls return.